**Controlling skills-directory plugins by policy in Claude Code**

To keep skills-directory plugins from loading, an administrator adds an entry to the `blockedMarketplaces` blocklist. To permit them under the allowlist, the administrator adds the same entry to `strictKnownMarketplaces`. There is no repository, URL, or path to fill in, because the entry consists of its type alone. That type is the `skills-dir` marketplace source, which won't load if written in `extraKnownMarketplaces`.

```json
{ "source": "skills-dir" }
```